Seven fields make up `Example`, which represents a single eval case in version 2 of the hillclimb state schema (`state.json`, used for the claude-api skill's eval reports). The ones marked required are `id`, `prompt` and `results`. `split`, `tags`, `meta` and `attachments` can all be omitted. `Attachment` describes an artifact, and `RepResult` describes one repetition of the case for a variant.

```ts
{
  id:       string,
  prompt:   string,
  split?:   "train" | "val" | "test",
  tags?:    string[],
  meta?:    { [k]: any },
  attachments?: Attachment[],
  results: { [variant_id]: RepResult[] },
}
```